**One federation issuer per Idira tenant, or one per trust domain? Planning Claude API access for several business units.**

One per trust domain. In Idira Secure Workload Access (SWA), each trust domain has its own issuer URL and its own signing keys, so Workload Identity Federation needs a separate federation issuer registered for each. If three business units each have a trust domain, register three issuers. To get each URL, request that trust domain from the Secrets Manager API, find `jwt.discovery_endpoints.oidc_discovery_url` in the response, and remove `/.well-known/openid-configuration` from the end. The `iss` claim in a workload's JWT-SVID, the short-lived token SWA issues, should equal the issuer URL you registered for its trust domain.